**Which prefix holds what? And where do our replies go?**

Customer-owned bucket, Enterprise Frontier Safeguards, Claude Platform. I need the prefixes for Transcripts and Safety Cases.

**Answer:** In EFS (in beta) on Claude Platform, each kind of file has its own prefix:

| Prefix | Contents | Written by |
| --- | --- | --- |
| `transcripts/` | Transcripts | Anthropic |
| `review-cases/`, `review-summaries/`, `review-notices/` | Safety Case files | Anthropic |
| `review-responses/` | Your team's responses | Your team |

Your replies belong under `review-responses/`, where no Anthropic role can write, change, or delete them. None of these files is permanent: the setup file, which you get from the Claude Console's **Connect storage** dialog, has lifecycle rules that expire all of them, your responses included, after the number of days set for each.